**List Service Account Workspace Members and archived service accounts**

List Service Account Workspace Members (`GET /v1/organizations/workspaces/{workspace_id}/service_accounts`, beta, Claude API) omits the memberships of archived service accounts from its results. This differs from how it treats an archived workspace: an archived service account is simply left out of the `data` array, whereas a request that names an archived workspace returns a 400 error.